Every skill in Anthropic's claude-for-manufacturing plugin brings in the plant setup page with `plant_setup.py find`, and the plant profile rides on that page. Anything placed inside the profile is therefore carried along with it. This is where the floor layout is stored, as one section per site. What gets saved is the content read from the floor plan; the original drawing is not kept. These storage rules come from the contract `floor-layout.md`.